**I ran the Code Review Plugin's `/code-review` on my pull request and nothing showed up on GitHub. Is it broken?**

Not necessarily. Anthropic's Code Review Plugin skips four kinds of pull request: closed ones, drafts, trivial or automated ones, and those that already have a review. Check whether yours falls into one of those groups. The fifth cause to check is the result itself: if no issue reached a confidence score of 80 or higher, no comment is needed and none is posted. Remember as well that the command prints to the terminal by default and posts to the pull request only with the flag:

```bash
/code-review --comment
```